**We have an encryption key config tied to one user profile, and I tried to make a new Workspace with it but without any profile. The Claude API said `key_profile_mismatch`. Surely leaving the profile blank is fine?**

Not with that key. An External Key and its Workspace must have the same user profile, or both must have none. Create Workspace (`POST /v1/organizations/workspaces`) returns `key_profile_mismatch` with HTTP status 400 whenever, after the request, the key and the Workspace would not share a user profile. That covers your case, and also two different profiles, or a profile on the Workspace only.

Either set `user_profile_id` to the key's profile, or choose an `external_key_id` with no profile. Choose carefully: a Workspace's user profile can't be replaced or removed later, and an attached key can't be detached or replaced.